1Password for Claude delivers credentials to a web page through a secure channel that 1Password handles, and the injection takes place outside Claude's view. The credentials remain encrypted in 1Password and stay under the user's control. The integration is a beta for paid Claude plans, used with Claude Desktop on macOS and Claude in Chrome for browser tasks that require signing in.